**Q: I want to try the Claude Code extension for VS Code, but my work laptop has a fairly old install. What do I need before I start?**

Check your editor version first, because the Claude Code extension requires VS Code 1.94.0 or later. You also need an account, and either of two kinds works: a Claude plan that includes Claude Code, or a Claude Console account if you pay for API usage. If your organization instead provides Claude through Amazon Bedrock, Google Cloud, Microsoft Foundry, or its own gateway, the extension can use that too, but it has a different sign-in setup. An install older than 1.94.0 has to be updated before you can use the extension.